**`editorMode` and `emojiCompletionEnabled`**

These two Claude Code settings change how the input prompt behaves. `editorMode` lets you use vim key bindings in the input prompt. `emojiCompletionEnabled` lets you turn off `:shortcode:` emoji suggestions and replacement in the prompt input. Both are interface and terminal settings with the scope `Any file`, so user, project, local, and managed settings can each contain them.